**Q: Half our tooling depends on `GOOGLE_CLOUD_PROJECT` being set everywhere. Will that accidentally switch everyone's `ant` to Claude Models on Google Cloud (Anthropic managed)?**

No. That variable alone doesn't make the `ant` CLI use the platform. It is only a fallback source for the project ID, consulted after `ANTHROPIC_GOOGLE_CLOUD_PROJECT`.

The switch happens when the project, the workspace ID or the location is set through the platform's own variables or flags. Examples are `ANTHROPIC_GOOGLE_CLOUD_PROJECT`, `ANTHROPIC_GOOGLE_CLOUD_WORKSPACE_ID`, `ANTHROPIC_GOOGLE_CLOUD_LOCATION`, `--google-cloud-project` and `--google-cloud-workspace-id`. Colleagues who do want this platform must set at least one of those and should run `ant` 1.43.0 or later, because builds before 1.39.0 ignore these settings. `ant auth status` tells each person whether `Google Cloud` is the active credential.